Visitors to a public aquarium type questions about the tanks into a touchscreen, and a Java service packages each one for Claude Managed Agents (beta). The developer always found it odd to tell a text block that it holds text. After the upgrade to Java SDK v3 (Claude API version 2026-10-21), that very line, `.type(BetaManagedAgentsTextBlock.Type.TEXT)`, refers to an enum that is gone.

In v3, a required `type` with one possible value is a `JsonValue` that the builder fills in. Delete the call:

```java
BetaManagedAgentsTextBlock block = BetaManagedAgentsTextBlock.builder()
    .text("Hello Claude!")
    .build();
```

There is a shorter form too. A class left with exactly one required field gains a factory method that takes it. Here that field is `text`, so `BetaManagedAgentsTextBlock.of("Hello Claude!")` builds the block as well. The JSON that the SDK sends is unchanged.